**When does a new Claude Enterprise key start protecting data?**

Protection by a customer-managed encryption key (CMEK) on Claude Enterprise covers data written after the key is added. Clicking **Add** with your Azure Key Vault details starts a check that may need up to 30 seconds. If **The encryption key couldn't be added.** shows up, look for the cause and try again. The message that marks success, followed by a click on **Done**, is **Encryption key configured.**